**I maintain our agent loop. Walk me through wiring up a "you've been quiet" reminder for Claude Fable 5.2.**

This works only on platforms that support mid-conversation system messages.

1. Set `thinking.display` to `"summarized"` or `"updates"` (beta, `thinking-display-updates-2026-08-18` header). At the default `"omitted"`, all `thinking` blocks are empty.
2. Count consecutive tool-calling steps that have no `text` block and no `thinking` block containing text.
3. Once several pass in a row, append the reminder below after the latest tool results.
4. Send it as a turn-scoped system message with `clear_at: "next_user_message"` (beta, `mid-conversation-system-clear-at-2026-08-21` header).
5. Keep it unchanged in `messages` on later requests, because removing or rewording it invalidates the thinking blocks that follow.

```text
The user hasn't heard from you in a while: say in a few words what you're doing, then continue.
```